A developer at a real-estate listing site keeps two text files open, pasting Claude's answers into each. One file holds property descriptions from a terse, bullet-style prompt, and the other holds descriptions from a prompt with a warmer tone. She flips between windows and loses track of which wording produced which paragraph.

Output comparison mode in the Developer Console (console.anthropic.com) is built for this. Anthropic added it on July 9, 2024, to let developers compare the outputs from different prompts side by side. She can use it on her terse prompt and her warm prompt and read the two results next to each other, with no copying between files. If she needs more sample inputs to judge by, the Developer Console also gained automatic test case generation using Claude on that same date.